Closing a tab loses the draft playlist in a community radio station's scheduling site. To protect those drafts, a developer put a global flag at the top of his driver's tab-closing method and returns early when it's set. He worries that a refactor will drop the check.

The flag isn't needed. His driver uses the browser toolset in the Anthropic TypeScript SDK (beta), where each browser action is a member that the `configs` option can disable:

```typescript
const browser = new MyBrowser(backend, {
  configs: { close_tab: { enabled: false } }
});
```

Here `MyBrowser` is his driver class and `backend` is what it operates. The SDK enforces the setting itself. A call to `close_tab` is refused before any of his code runs, so the method body is never reached. The Python SDK's browser toolset treats disabled members the same way.